**How do I get Claude Cowork to have the pipeline review ready every Monday without me kicking it off?**

Set up a scheduled task. There are two ways in: type `/schedule` in the prompt, or open Scheduled in the Cowork sidebar. For example:

```
/schedule Every Monday at 8am, run /pipeline-review against the current Salesforce pipeline and write the scored sheet and review doc to a new folder under Pipeline named for the week.
```

Claude Cowork then runs the `/pipeline-review` skill every Monday at 8:00 AM and writes the scored sheet and review doc to a weekly folder. If you've customized the skill, your version does the scoring, and the review is waiting before the meeting begins.